**New to customer-owned storage for Claude on Google Cloud's Agent Platform. I set a bucket for a region and the status reads `pending`. What is happening, and how can I tell whether anything has gone wrong?**

A `pending` status means the region is verifying the Cloud Storage bucket that you configured. You see it in the `storage.status` map returned by the Claude API's beta Get Google-Managed Project Data Controls endpoint.

To spot problems, read the `failed_checks` array on that region's entry. It lists the checks that the latest reported verification attempt failed, each with a `check` name and a `message`. An empty array means that none has failed. It doesn't mean verification is finished, because a bucket that passed and is applied shows `active`.